# Troubleshooting: my Claude Code Desktop scheduled task ran late, didn't run, or left no visible session

These entries cover local scheduled tasks, the kind that the Claude Code Desktop app runs on your own computer.

**It always starts a few minutes after the time I set.**
This is intended. Desktop holds each task back briefly to stagger API traffic, and the delay is fixed per task, so you will see an identical offset every time.

**It never started at the scheduled time.**
Check whether the app was closed or the computer was asleep, because a local task needs the app running and the machine awake. A time slept through is skipped. To block idle-sleep, enable **Keep computer awake** under **Settings > Desktop app** or **Settings > This computer > System**. Leave the laptop lid open as well, since shutting it causes sleep even with that setting on.

**Runs are skipped, and even Run now does nothing.**
Look at the task's model. If that model requires usage credits on your plan, Desktop can skip both scheduled runs and **Run now**. Open the task's detail page and resolve it in one of two ways: select a different model, or choose to continue with usage credits.

**It ran, but I can't find it in the sidebar.**
The session list can carry a **Scheduled** group holding one row for each task, and clicking a row opens the session from that task's latest run. In the current layout the group has to be switched on: open the **Group and sort** menu, select **Show**, then **Scheduled**. It appears collapsed, so click its heading. In the earlier layout the group is already in the session list and there is no setting to change.